**Five things a new engineer would need explained**

A newcomer to a legacy codebase may find that the README, the docs and the comments describe something different from the code's real behavior. To surface those mismatches, Claude sets the written descriptions beside the actual behavior and picks the five behaviors or subsystems most in need of explanation for a new engineer. The code-modernization plugin assigns this comparison to the documentation-gaps step of its modernize-assess command, which runs when a single system is being assessed.